**Q: Our booking software has no official Claude connector. Can Claude for Small Business still talk to it?**

The Claude for Small Business plugin includes a skill for this case, `build-connector`, which gets Claude talking to a tool nobody built an official connector for. It first works out what the system is. It then checks the Claude connector directory to see whether a connector already exists, and only when there isn't one does it link the tool through Zapier. Zapier is also one of the plugin's 37 partner connectors.